Legacy status on Claude Opus 4.6 does not mean that the model is gone. Its full status is Active (legacy), and it remains available. The model was released on February 5, 2026, and its retirement will come no sooner than February 5, 2027. Developers who use it should consider migrating to Claude Opus 5.6, which is the current Opus model.